Leave `system` untouched and add to the end of the conversation: that is how a Claude API application reports running time to the model. After the most recent user message, it appends one more message stating how much time has gone by, sent as a mid-conversation system message if the model accepts those. This appended message is the elapsed-time clock, used when wall-clock time matters and Claude has been told so.